**My browser login to an MCP server succeeded and an authorization code came back, so surely Claude Code rejecting it over an "issuer mismatch" is a bug?**

It's deliberate. When the authorization server redirects back to Claude Code during an MCP OAuth sign-in, Claude Code compares the redirect's `iss` parameter with the issuer given in the server's OAuth metadata. A wrong issuer at that point is what an authorization server mix-up attack looks like. For that reason Claude Code does not exchange the authorization code, and it fails the sign-in. The error, which begins `Issuer mismatch in authorization response (RFC 9207)`, appears in the `/mcp` server menu after the browser step.